**Create Plugin (`POST /v1/organizations/plugins`)**

Create Plugin is the endpoint of the Claude Plugins API that makes a new organization-owned Plugin together with its first version. The request is a `multipart/form-data` upload of the version's files, each part sent as `files[]`. Two form fields are optional: `marketplace_id`, which picks the plugin marketplace that the Plugin goes into, and `release_notes`, which is stored with the version. The endpoint serves Claude Enterprise organizations only, and excludes those with HIPAA readiness enabled.